Overflowing text in a slide section is handled by shrinking the font 1pt, so that no content has to be cut. Gaps are not hardcoded either: with no separate header textbox, paragraph spacing supplies 6 points after the header and 3 points between bullets.

```python
p.space_after = Pt(6)  # Small gap after header
p.space_after = Pt(3)
```

These are the key spacing principles of fsi-strip-profile, the company profile skill that Anthropic includes in the investment-banking plugin of anthropics/financial-services.